Each time a chemistry group needed one more website reachable from its analysis code, the department's administrator edited a settings file and redeployed it to forty laptops. Pointing everyone at the internal package mirror meant the same chore again.

For the Claude Science desktop app, these two settings don't have to travel through each member's config.toml, the per-member configuration file. The sandbox network allowlist and the package mirror can instead be set once for every member under **Organization settings** > **Claude Science**. The sandbox is the local environment in which the app runs analysis code, so one change in Organization settings replaces a round of file deployments.

The standalone desktop app has since closed, and Claude Science is now in Claude. Access to the old app ended on December 16, 2026, or on January 8, 2027 for Enterprise.